**Why pay for `high` effort on tasks that pass at `low`?**

Picture a queue of code fixes where a test suite marks each attempt as passing or failing. Fixes that pass on a `low` effort attempt need nothing more, and `high` effort can be reserved for a second try at those that failed. Anthropic's internal, directional tests put the saving near 40% against using `high` throughout, with no change in pass rate. This Claude Platform approach, re-running failures, applies only when outputs can be checked.